A team that wants to know the exact hour of its next security scan won't find one, because the risk and complexity of new changes drive when scanning happens. This is how continuous monitoring works in Claude Security, available in beta on Enterprise plans: once the baseline scan is done, Claude watches for new commits and regularly scans what changed. Run time is not fixed either, since it depends on the repository and on what the agent does during the scan.